On third-party (3P) deployments, Anthropic's default plugin marketplace was no longer added automatically as of Claude Desktop v1.18286.0, dated 2026-07-02. The route for supplying marketplaces became the beta managed configuration key `allowedPluginMarketplaces`. One older key went away in the same change, having done nothing on third-party deployments: `disableDefaultPlugins`.